`credential: validation status` is a line printed during setup of the Sentry triage Managed Agents quickstart, and it is one of three things the quickstart's CLAUDE.md tells Claude to check. The other two are any `session.error` from the run and the downloaded report, which Claude is to inspect. Together these checks follow the flow of `./agents/setup.sh`, `deploy.py` and `run_now.py`.